An agent that needs both built-in tools and tools you define yourself lists the two kinds side by side in one `tools` array when it is created with `POST /v1/agents` in Claude Managed Agents (`managed-agents-2026-04-01` beta). The permission policy sits in a different place for each. On a `"type": "custom"` tool it is a field of the tool object:

```json
"permission_policy": { "type": "auto" }
```

For the built-in tools it is nested inside `default_config`, while `configs` toggles tools by name. That built-in entry is `agent_toolset_20260401`:

```json
{
  "type": "agent_toolset_20260401",
  "default_config": { "permission_policy": { "type": "auto" } },
  "configs": [
    { "name": "web_fetch", "enabled": false },
    { "name": "web_search", "enabled": false }
  ]
}
```